**Promotions, delivery and return policies**

Setting up or checking a promotion, handling shipping rates and delivery times, and working with return policies and regions all fall under one skill when Google Merchant Center is managed from Claude through Markifact. Although returns do not appear in its name, they are part of its scope. In the Google Merchant Center by Markifact plugin, this skill is google-merchant-center-promotions-shipping.